A university's IT group runs Claude-based course helpers for dozens of departments and needs a complete roster of the Amazon S3 buckets it has registered. Fetching them one ID at a time from an old wiki page keeps missing entries.

The Admin API for Enterprise Frontier Safeguards (EFS, a beta feature) customer-owned storage has a list call: `GET /v1/organizations/external_storage`. It returns the organization's buckets with the most recent first, and a page holds 20 unless the caller asks for more.

There are two ways to get past the first 20. Adding `?limit=` raises the page size, to a maximum of 1,000. To continue to another page, the script takes the `next_page` value from the response and sends it as `?page=` in the next request.